# Comparing the VC++ Runtime DLL Lists for Zoom Meeting SDK Apps on Windows

The Zoom plugin for Claude, a partner-built plugin in Anthropic's `knowledge-work-plugins` repository, gives a separate list of Microsoft Visual C++ (VC++) runtime DLLs for each architecture that a Windows Meeting SDK app can target. The table sets the three lists side by side.

| DLL | x64 | x86 | ARM64 |
|---|---|---|---|
| `concrt140.dll` | Yes | Yes | Yes |
| `msvcp140.dll` | Yes | Yes | Yes |
| `msvcp140_1.dll` | Yes | Yes | Yes |
| `msvcp140_2.dll` | Yes | Yes | Yes |
| `msvcp140_codecvt_ids.dll` | Yes | Yes | Yes |
| `vccorlib140.dll` | Yes | Yes | Yes |
| `vcruntime140.dll` | Yes | Yes | Yes |
| `vcruntime140_1.dll` | Yes | No | No |
| `msvcp140_atomic_wait.dll` | No | No | Yes |
| `api-ms-win-core-*` set | Yes | Yes | No |
| `api-ms-win-crt-*` set | Yes | Yes | No |
| `ucrtbase.dll` | Yes | Yes | No |
| `API-MS-Win-core-xstate-l2-1-0.dll` | No | Yes | No |

Seven DLLs are common to all three architectures. The x64 list extends them with `vcruntime140_1.dll`, the `api-ms-win-core-*` and `api-ms-win-crt-*` sets, and `ucrtbase.dll`.

Only two entries separate x86 (32-bit) from x64. The x86 list leaves out `vcruntime140_1.dll` and gains `API-MS-Win-core-xstate-l2-1-0.dll`; every other file name matches.

ARM64 has by far the shortest list, at eight files: the seven shared DLLs plus `msvcp140_atomic_wait.dll`, which neither of the other lists contains. Before those eight are copied, the SDK's `bin/aomhost` directory is removed.